**Q: I put the client certificate host list and the Console sign-in enforcement setting on our bootstrap server, like everything else. Claude Desktop acts as if neither exists. Bad JSON?**

The location is the problem, because neither key is accepted from a bootstrap server. When Claude Desktop v5.11492.0 (2026-11-12) introduced them, each had a restricted origin.

`builtinBrowserClientCertificateHosts`, the sites allowed a client certificate in the built-in browser and preview panes, was read at launch from machine-wide device management only. A value in a local configuration file, in per-user Windows policy, or served by a bootstrap server or the Admin Console was ignored.

`enforceConsoleSignInOrgList`, which enforces Required organization for Claude Console sign-in, was read from a device profile only. Local-file, bootstrap-server and Admin Console values were ignored. A profile containing it also replaced the settings made in Setup.